A test-driven approach with Claude Code means having Claude write tests for a feature first and then asking it for code that passes them. This approach often produces more robust code. The reason is that the tests give Claude clear success criteria to work toward as it iterates on the implementation.